`anthropic-priority-input-tokens-*` and `anthropic-priority-output-tokens-*` are Claude API response header groups that apply to Priority Tier only, with three headers in each. `anthropic-priority-input-tokens-limit` and `anthropic-priority-output-tokens-limit` state the maximum Priority Tier tokens allowed within any rate limit period. `anthropic-priority-input-tokens-remaining` and `anthropic-priority-output-tokens-remaining` state what is left before rate limiting, rounded to the nearest thousand. `anthropic-priority-input-tokens-reset` and `anthropic-priority-output-tokens-reset` state when the limit is fully replenished, in RFC 3339 format.